`409` with nothing in `error.details.error_code` reports a collision in the Claude Tag API: while your request was running, something else modified or removed the resource. Respond by reading the resource again, then resend the change only if it's still needed. The status doesn't guard against every overlap, because a change that completes after your read but before your write causes no `409`. The API is a beta that only Claude Enterprise organizations can call.